A backend developer named Tomasz was asked to tidy up after a finished hackathon. One item on his list reads "shut down the team's Claude Console setup." He belongs to the organization as an ordinary member, and the teammate who set it up holds the Admin role.

Tomasz cannot complete this item himself. Only Console Admins can request deletion of a Claude Console organization, so the task has to go to the teammate with the Admin role. That person logs in to their Console Admin account and uses the red "Delete organization" button on the Organization page, platform.claude.com/settings/organization.

What Tomasz can still do is help with the preparation. Deletion affects all users in the organization, so everyone should be told beforehand, and any necessary data should be backed up because the action cannot be reversed after seven days.